**Clearing earlier reasoning from an agent's context**

Reasoning that Claude wrote on earlier turns of an agent loop is intermediate material, and left alone such tokens add to the input of subsequent turns. On the Claude API, thinking blocks from prior turns can be removed with context editing, the beta feature (`context-management-2025-06-27`) for pruning stale content. The edit for this job is named `clear_thinking`. It addresses thinking blocks only, while stale tool results call for `clear_tool_uses`.